The learning lead at a firm with offices in Paris, Madrid, and Tokyo doubts that findings about AI habits apply beyond English speakers. Anthropic's AI Fluency Index (February 2026) compared behavior rates in Claude.ai conversations across six languages: English, French, Spanish, Chinese, Japanese, and German. The rates were consistent, with most behaviors varying by 3 percentage points or fewer across the language groups. French, Spanish, and Japanese are all on that list, so the lead can cite the result when planning training for those offices. Two limits apply. The comparison covers those six languages, and the sample consisted of Claude.ai users in multi-turn conversations during January 20–26, 2026, who likely skew toward early adopters already comfortable with AI.